**Claude's ClinicalTrials.gov connector: endpoint timeframes in precedent trials**

The ClinicalTrials.gov connector gives Claude a way to report the measurement timeframes that earlier studies attached to their endpoints (their outcome measures). For protocol design in cardiology, a user might write:

"Analyze endpoints for completed heart failure trials - what timeframes do they use?"

This prompt limits the request to completed trials in one condition and asks specifically about timing. Related tools in the connector include `analyze_endpoints`, which compares outcome measures across trials, and `get_trial_details`, which takes an NCT identifier and returns primary and secondary endpoints with their measurement timeframes.